`onMeetingJoined`, `onInMeetingCallback` and `onMeetingEnded` are the stored callbacks of the `MeetingServiceEventListener` template in the Zoom plugin's Windows Meeting SDK reference, from Anthropic's knowledge-work-plugins repository. Despite its name, `onMeetingJoined` runs on `MEETING_STATUS_CONNECTING`. `onInMeetingCallback` runs on `MEETING_STATUS_INMEETING`. `onMeetingEnded` runs on two statuses, `MEETING_STATUS_FAILED` and `MEETING_STATUS_ENDED`, and the failure case also logs the `iResult` code. Every callback is null-checked before it is called.

```cpp
    case MEETING_STATUS_CONNECTING:
        std::cout << "Meeting status: CONNECTING" << std::endl;
        if (onMeetingJoined) onMeetingJoined();
        break;
```